**Is Anthropic's Sales plugin only for Claude Code, or is it meant for something else? And what does it actually help with?**

The Sales plugin, published in Anthropic's GitHub repository anthropics/knowledge-work-plugins, is primarily designed for Cowork, Anthropic's agentic desktop application. It also works in Claude Code, so Claude Code is supported even though Cowork is the main target.

Its scope is the whole sales day. That means preparing for calls, summarizing them and following up afterward, researching accounts, working deals, reviewing pipeline and writing the forecast. A seller could use it in the morning to get ready for a meeting and again at quarter's end to draft the forecast.